The Slack × Claude Managed Agents app reads its configuration from `.env` in the version that lives in the claude-quickstarts repository. The old version, which lived in claude-cookbooks, read it from `.env.local`. The file name is one of three things that changed when this example for Claude Managed Agents, Anthropic's hosted runtime for stateful, tool-using agents, moved between the two repositories.

```
claude-cookbooks version:   .env.local
claude-quickstarts version: .env
```